**Troubleshooting: no "attach" method and no CLI command for CMEK keys (Claude Admin API)**

**Situation.** An administrator wants a workspace to use a customer-managed encryption key (CMEK), which the Admin API calls an external key. Two attempts lead nowhere. Looking for external keys under `ant beta:organization` turns up no listed command, and the Python SDK accessor `client.beta.organization.external_keys` lists nothing that links a key to a workspace.

**First cause: the wrong tool.** External keys are the single resource in the Admin API's endpoint coverage without an `ant` CLI command listed. Reach them through the SDK accessor, or over REST at `/v1/organizations/external_keys`. A curl request there also needs an `anthropic-version` header, for example `2026-10-21`.

**Second cause: the wrong resource.** CMEK work is split in two, and only half of it lives on the key.

| Task | Resource | Operation |
| --- | --- | --- |
| Handle the key | `client.beta.organization.external_keys` | `create`, `validate` |
| Attach the key to a workspace | `client.beta.organization.workspaces` | `update` with `external_key_id` |

**Fix.** Take the key's ID, which begins with `ekey_`, and pass it in an update of the target workspace. The workspace ID goes first as a positional argument. Here `client` is a default Python SDK client, which reads its credential from the environment.

```python
client.beta.organization.workspaces.update(
    "<workspace-id>",
    external_key_id="ekey_...",
)
```

**If `client.beta.organization` itself is missing.** The Admin API is available in SDK releases from August 26, 2026 on, so an older installation needs an upgrade before either accessor can be used.